Asking Claude to operate your screen from the Claude Desktop Code tab works only after some preparation, so check it first. Mac users must grant the Accessibility and Screen Recording permissions, which let Claude act on the screen and see it. Users on both macOS and Windows must confirm in the app's Settings that the feature, named computer use, is turned on.